**Once a Claude Managed Agents session is idle, its file list is final, right? I want my Go integration test to assert on the outputs immediately.**

Idle does not mean that every output is listed yet. Output files can take a few seconds to show up after the session goes idle, so an immediate assertion may miss a file that appears moments later. Have the test repeat the listing when an expected file is absent.

In the Anthropic Go SDK, this is the beta call to run again on each attempt:

```go
files := client.Beta.Files.ListAutoPaging(ctx, anthropic.BetaFileListParams{
    ScopeID: anthropic.String(session.ID),
    Betas:   []anthropic.AnthropicBeta{anthropic.AnthropicBetaManagedAgents2026_04_01},
})
```

Iterate the fresh result, look for the output you expect, and report a failure only after the retries come up empty.